Daniel, a volunteer who likes cleanup work, compared the plugin folders in the claude-for-legal repository and noticed that the lists of files excluded from version control are not identical. He is tempted to paste one version into every plugin and submit it as housekeeping.

These are the per-plugin `.gitignore` files; the repository layout places one in each first-party plugin directory. The repository's CLAUDE.md already acknowledges that they differ slightly across plugins and lists them under "Things to leave alone." It describes the differences as probably intentional, which stops short of saying they certainly are, and it says to ask before unifying them.

For Daniel, the step that comes first is a question, raised before any edit. Until he has an answer, each plugin's `.gitignore` stays as it is.